**Q: Which acquired or closed companies does the S&P Global funding-digest skill leave off its medical device, consumer social and logistics lists?**

One from each, according to the skill's Sector Seed Companies Reference in anthropics/financial-services, which lists the seed companies that start a sector search. Shockwave Medical is excluded from Medical Devices because Johnson & Johnson acquired it in May 2024, leaving it a subsidiary with no independent funding rounds. BeReal is excluded from Consumer Social / Media because Voodoo acquired it in June 2024 and it is now a subsidiary. Convoy is excluded from Logistics / Supply Chain because it shut down operations in October 2023. Convoy's identifier still resolves and its historical rounds are available, but no new activity will appear.